**Q: Our open orders have promised dates months out. Those shouldn't count as "dates in the future" errors in data-consolidate, correct? And what happens when one part shows up in two units?**

Correct. In the Claude for Manufacturing data-consolidate skill, the `future_timestamp` flag applies on any tab, but it tests only created, last-modified and transaction dates that fall after the run time. Due, promised and delivery dates are excluded from the test. When the flag does fire, the source's `as_of` value is treated as untrusted.

Two units for one key raise a different flag, `units_conflict`, also on any tab. The skill then computes no total across the two units and makes no conversion between them.